**Attach conditions for Claude Tag access bundles**

Attach conditions are a Claude Tag setting for access bundles, added in the Claude Code 2.1.275 release of September 17, 2026. They govern which kinds of channel a bundle applies in. With them, an Owner could let a bundle also apply in channels with guests or in Slack Connect channels, and not just in member-only channels.